**Building a transcript from agent text**

Assembling a full record of what the agent wrote by collecting one event type is an assumption to drop when you enable async tools on a Claude Managed Agents (beta) session. A client written for sessions without the setting may count on each piece of the agent's text arriving as its own event. Under async tools, where calls run from scripts while the agent continues, the client shouldn't depend on `agent.message` to deliver all of that text.